**Q: Help! I added `forceLoginOrgUUID` to our Claude Desktop profile and now none of our Enterprise Admin Console settings apply. What did I break?**

Check the value first. If it lists only other organizations' IDs, or Claude Desktop can't read it, the app uses only the managed profile and the console's settings stop applying. To recover:

1. Correct the value. A single ID has no braces or quotation marks, and several IDs go in a JSON array as one string, such as `["ID-1","ID-2"]`.
2. Restart Claude Desktop.
3. If the console's settings don't return, have the user sign in to your organization again.

Confirm the app version too: versions before 2.37337.0 ignore the admin console when this key is set.